**Prompt caching on short tasks: Claude Cookbook results**

Prompt caching on the Claude API stores the repeated start of a prompt (the prefix) so later calls skip reprocessing it. In the Claude Cookbook's latency optimization eval, published November 2, 2026, enabling it for Opus 5.5 at medium effort cut cost per task by 85%, from about $0.25 to about $0.04. Accuracy (99.0% versus 98.4%) did not change significantly. The p90 time to first token moved from 0.70s to 0.69s and p50 time to last token from 6.1s to 6.2s, both within run-to-run noise. Tasks averaged 3.5 calls on prompts of about 17,000 tokens, leaving little prefix to skip.